Having stated the timezone of every system, a systems integrator wants proof that the answers are right. The offset self-check supplies it. It is Part 3 of the time interview in the Claude for Manufacturing plugin's `onboarding` skill, and the `time-config.md` file calls it the point of the whole interview, because a declared configuration is only a claim until tested against data. There are four steps. Find one event recorded in two systems. Convert both timestamps into a single zone using the per-source clock declarations from Part 1. Compare them; they should agree to within the systems' own recording granularity. Report the observed skew whether or not it is zero, since a zero result is a confirmed configuration and worth saying out loud.